Amazon Bedrock caps each base64-encoded image sent to Claude at 5 MB, half of what two other platforms permit. The Claude API and Claude Models on Google Cloud (Google managed) each accept up to 10 MB per image, also measured base64-encoded. Dimensions have their own limit of 8000x8000 px per image. That figure tightens when a request contains more than 20 images, because a stricter per-image dimension limit then applies to every image in the request.